**Five rounds of edits to my agent's skill file and the eval score hasn't budged. Is the skill already optimal?**

That is one explanation, but test another first: the eval may not depend on the skill. Disable the mechanism you've been tuning and run the eval again. If the score barely drops, the eval isn't measuring that mechanism, and no amount of tuning will show up in the results, however good the edits are. A clear drop tells you the mechanism does drive the score. This disable-and-rerun check belongs before the first round of a hill-climb on a Claude app, while you are still choosing which eval or slice to iterate on.